**The `agent_toolset_20260401` entry in a YAML `tools:` list**

`type: agent_toolset_20260401` marks the built-in toolset in a YAML body for `ant beta:agents create`, the beta command in Anthropic's `ant` CLI that creates a Managed Agents agent. The entry also has `default_config`, which holds a `permission_policy`, and `configs:`, a list that names individual tools with an `enabled` value.

```yaml
tools:
  - type: agent_toolset_20260401
    default_config: {permission_policy: {type: auto}}
    configs:
      - {name: web_fetch, enabled: true}
      - {name: web_search, enabled: true}
```

Both web tools are on here because this configuration is for a research agent, which needs the web. For other agents, set both to false.